When AWS credentials are masked in the Claude Code sandbox, commands sign requests with a placeholder access key ID, and the sandbox proxy re-signs them on the way out. Three request forms can't be re-signed: aws-chunked streaming uploads, presigned URLs, and SigV4A asymmetric signatures. Their handling is chosen through the `streaming`, `presigned`, and `sigv4a` keys of `sandbox.credentials.sigv4`. Requests signed with any other key fall outside this setting, and its scope is limited to user and managed settings.